A Markdown document of headings and bullets, moving from construction materials through certifications, sustainability figures, durability, dimensions and compliance tests to manufacturing and supply chain, was one result of a request for water bottle marketing copy. That spec-sheet shape came from the worker LLM whose subtask type was technical-specifications. An orchestrator LLM had created the subtask during the sample run of the Claude Cookbook's Python tutorial on the orchestrator-workers pattern, published December 19, 2024, with detail-oriented shoppers and e-commerce listings in mind.